The Interest Group creation template in SEP-1302, a Model Context Protocol (MCP) proposal created on 2025-08-05, has five items. It asks for the facilitator(s), an informal role that shepherds or speaks for the group, and optionally the maintainer(s), who officially represent the MCP steering group. It also asks the proposer to flag potential overlap with other Interest Groups, to explain how the new group differentiates itself from related ones, and to name the first topic to discuss.